**Grouping Zoom scopes into four application roles**

A backend that integrates with Zoom can group scopes into roles and decide access by role. One example uses four: `viewer` for "View-only access", `user` to "Manage own meetings and recordings", `manager` to "Manage meetings and view users", and `admin` for "Full administrative access". Every role carries its own list of allowed scopes. The roles belong to the developer's application and do not describe how Zoom authorizes requests internally. They are keys of the `ROLES` object in the Zoom plugin's authorization-patterns reference, which begins:

```javascript
/**
 * Role definitions with allowed scopes
 */
const ROLES = {
```